**Unexpected times beside each message in VS Code**

A student opens Claude Code in VS Code after an update and sees a time next to every message. She prefers a plainer view. She also wants to look at a plugin marketplace's install command before she runs it.

Claude Code 2.1.290 changed the VS Code extension to show message timestamps by default. The setting named Claude Code: Show Message Timestamps turns them off, so she can disable it to hide them again.

Her second wish is met by an addition in the same release. The Manage plugins dialog now offers a way to review and run a plugin marketplace's install or update command. She opens Manage plugins, reviews the command there, and runs it from the dialog. This works for update commands as well as install commands.